An AI security server for Inference hooks (Claude Enterprise organizations only) needs a way to tell a retried delivery from a new one. Anthropic retries exactly once, and only when the connection attempt fails. A suitable deduplication key has to differ between deliveries yet stay constant across that retry. The `webhook-id` header has both properties, which is why it is the value to use as the idempotency key when the server processes verdict requests.